Programmatic tool calling on Claude Platform turns a sequence of tool calls into one code block. Claude writes the code, and Anthropic's code execution sandbox runs it. Take a task that needs five functions: ordinarily it involves five roundtrips, each with a `tool_use` block requesting a call and a `tool_result` block returning the output. With programmatic tool calling, Claude emits a single script that calls all five functions from inside the sandbox.